**A DNS change that points your webhook URL at a private address**

If the domain of your receiver starts resolving to a non-public IP address, Anthropic turns the endpoint off. A `3xx` redirect has the same result, and so do deliveries that fail again and again. These are the three causes of automatic disabling in organization webhooks (Claude API, beta). While the endpoint is off, its events are skipped for good, with no later delivery. New deliveries need an update request that sends `"state": "enabled"`.